**`build-mcp-app` widgets as the step up from elicitation**

`build-mcp-app` widgets are interactive UI rendered inline in chat, and the elicitation reference of Anthropic's `build-mcp-server` skill names them as the escalation from elicitation, MCP's native forms. The signal to switch is data that doesn't fit elicitation's schema constraints, or a need for rich UI. The listed cases are nested or complex data structures, scrollable or searchable lists (100+ items), visual preview before choosing (image thumbnails, file tree), live-updating progress or streaming content, and custom layouts, charts or maps.